A wedding photographer finishes reading her growth report and asks herself what to do with it next.

The growth-pulse skill in Anthropic's Small Business plugin ends with what the report found in one line, then the single most relevant next step and at most two others nearby, for a maximum of three offers. Each offer is a phrase she can say. When the actions point at content or promotion, "what should I promote" runs `content-strategy`. When the funnel, the path from lead to won deal, is the problem, "fill my funnel" runs `/grow-pipeline`. For the finance side, "how's the business doing" runs `business-pulse`, the finance-side twin of growth-pulse. Claude is told never to repeat an offer the owner declined in the same session, so if she turns down the promotion offer, it does not come back.